**What is the Humantic AI plugin in the Claude marketplace, and who makes it?**

Humantic AI is a plugin listed in the Claude marketplace and made by Humantic AI, Inc. Its listing describes it as "Buyer intelligence for sellers." The plugin connects Claude to Humantic AI for four kinds of work: account research, people research, buyer signals and personalized email. It also adds seven sales skills that use that connection, which the listing names as buyer read, meeting prep, pursuit plan, prospecting, sales email, buying committee and expansion play.